# How to give a team a shared dev container for Claude Code

A dev container is a Docker container managed by VS Code or a compatible editor. Claude Code runs inside it, and your project is mounted in. A repository defines its own dev container through a `.devcontainer/` directory, and the approach requires Docker.

1. **Begin with the published example.** The claude-code repository offers an example dev container whose iptables firewall is default-deny.
2. **Copy the example into your repository.**
3. **Adapt three things to your environment:** the firewall allowlist, the base image, and the pinned Claude Code version.
4. **Commit it** to each repository where the team should share the same environment.

## What the commit does and does not achieve

Committing the dev container standardizes the setup, but only as a convention. Claude Code does not require a container, so the files in the repository are not an enforcement boundary, and a developer can still start Claude Code outside the container. If that must not be possible, block it with your organization's device management or software allowlisting tools.

The one sandboxing approach that Claude Code enforces itself is the built-in Bash sandbox, which restricts the filesystem and network access of Bash, PowerShell, and Monitor tool commands and does not support native Windows. Administrators deliver its `sandbox` settings keys through managed settings, either as an MDM-managed file or as server-managed settings from claude.ai. An example sandbox policy is available as a starting point.

Isolation has limits under every approach. A session with network access can leak data that Claude can read, and a session with write access to the project directory can change the code there.